Adaptive thinking, the mode in which a model decides how much to think, is always on for Claude Opus 5.5 and can't be turned off. Developers control how deeply Claude Opus 5.5 thinks with the effort parameter. On the Claude API, the default effort for this model is `medium`, so a request that leaves effort unset runs at that level.